Client counseling and final contract review require judgment, and reviewers can concentrate on such work when Claude handles the drafting. Legal teams typically begin with tasks that are heavy in documents, standard in shape and reviewed by a human before shipping. This account comes from Anthropic's guide "Claude for the legal industry," which follows it with use-case lists that it presents as illustrations and not as a complete inventory.